**The environment work poller and worker skip client key headers**

The environment work poller and worker in the TypeScript and Go Anthropic SDKs are given a key of their own. On Claude API version `2026-10-21`, they therefore omit certain client headers from their own requests. In TypeScript, those are the `X-Api-Key` and `Authorization` default headers. In Go, where the types are `environments.WorkPoller` and `environments.EnvironmentWorker`, the omitted header is a hand-set `X-Api-Key`.